"Don't just summarize — interpret" is the element of the starting system prompt that changes how the agent handles conflicting evidence in the account-intelligence breakout of Anthropic's Agent SDK workshop. Account A-2201 shows strong usage and also a departing executive sponsor. With this instruction in place, the agent weighs the sponsor signal against the usage signal instead of listing the two neutrally, and its typical rating for the account is "At-risk (despite strong usage)".